**Checking a model's lifecycle stage and capabilities from Go**

Filtering models by lifecycle stage, reading `line` on a model object, and seeing web search and code execution support among a model's capabilities all became possible in anthropic-sdk-go on 2026-10-07, with release 1.79.0. The lifecycle stage fields and filter belong to `/v1/models`. Thinking types reported in model capabilities grew twice: `disabled` joined in that release, and `between_tools` followed on 2026-10-15 in Anthropic Go SDK 1.82.0.